Guzzle 7 is installed next to the Anthropic SDK when a PHP application is prepared for Claude in Microsoft Foundry, with the version constraint `^7` written into the Composer command:

```bash
composer require "anthropic-ai/sdk" "guzzlehttp/guzzle:^7"
```

A C# application headed for the same platform has a shorter install step that names one package, `Anthropic.Foundry`:

```bash
dotnet add package Anthropic.Foundry
```